**Q: `ExpiresInSeconds = 31536000` for a one-year lifetime, counted from first use. OK? Claude Files API, C#.**

Neither part works. In the Anthropic C# SDK, `FileUploadParams.ExpiresInSeconds` tops out at 7,776,000 seconds, which is 90 days, so a year is out of range. The floor is 3,600 seconds, or 1 hour. The value must be a whole number of seconds between those two bounds.

The countdown begins at the upload, not when a message first references the file. You also can't change the value later, and a message that references an expired file fails. Make the upload through `client.Files` with no beta header, which requires SDK 12.41.0 or later.